In the Claude Code Setup plugin, Slash Commands is the recommendation category for quick workflows. The plugin's README offers three examples:

```
/test
/pr-review
/explain
```

Slash Commands sits beside four other categories, namely MCP servers, skills, hooks and subagents. After Claude scans a codebase with the plugin's skill, it recommends the top 1-2 automations in each of them.